**Decision Guide: Skill, Project, MCP, or Custom Instructions in Claude?**

Claude offers four ways to shape its work that are easy to confuse. Pick among them by asking what you want to give Claude.

**A repeatable procedure for one kind of task.** Use a skill. Skills are folders of instructions, scripts, and resources that Claude loads dynamically for specialized work, such as following brand guidelines in a document or running an organization's data analysis workflow. A skill activates when it is needed and works everywhere across Claude.

**Background knowledge for a body of work.** Use a project. A project supplies static background knowledge, and that knowledge is always loaded when you start a chat inside the project. A skill differs on both counts: it carries procedures, and it is not tied to chats in one project.

**Access to an outside service or data source.** Use MCP, the Model Context Protocol. MCP connects Claude to external services and data. A skill provides procedural knowledge, meaning instructions for how to complete a task or workflow.

**A preference that should hold in every chat.** Use custom instructions, which apply broadly to all your conversations. Skills are task-specific and load only when relevant, so they are the better home for a specialized workflow.

| Need | Choice |
|---|---|
| Same steps each time meeting notes are formatted | Skill |
| Reference material for every chat on one initiative | Project |
| Reach an external service | MCP |
| Guidance for all conversations | Custom instructions |

MCP and skills can be used together. The MCP connection gives Claude access to tools, and the skill teaches Claude how to use those tools effectively.